Two engineers on a travel-planning assistant agree that long itinerary chats should be summarized by the server. They discover that the Claude API has two ways to do it and can't decide where to begin.

Server-side compaction, which replaces older turns with a summary that Claude writes, comes in two kinds. With compaction on demand, the application asks for the summary by sending a request. With compaction at a token threshold, the API compacts when input tokens reach a trigger that the developer sets. Both are in beta, and each has its own beta header, so the header for one is distinct from the header for the other.

The travel team should start with compaction on demand, whose header is `compact-2026-09-04`. It covers more common use cases than threshold compaction, and Anthropic's guidance is to use on-demand compaction wherever it is available.